masnet-primeros-pasos is the skill in the Masnet plugin for Claude that holds the common rules for working with Masnet from the assistant, along with the first steps of the connection. According to its description, it should be used before the first query to Masnet in a conversation. The plugin serves Chile's public procurement.